**Is an agent definition frozen for as long as some session is running a workflow with it? I need to ship a fix today.**

No. Claude Managed Agents (beta) accepts an update to the underlying agent even while one of a session's workflow runs (background executions of multi-agent programs that the agent writes) is open. The session holds its own copy of the agent, though, and it keeps that copy when you update the underlying one.

The blocked request is a different one: updating the session's own `agent` field. It returns 400 with `error.details.error_code: "workflow_run_open"` as long as any run is open, paused runs included. To change the agent in that session, wait until every run has its `workflow_run.status_ended`, or ask the agent to stop its runs.